**Q: Walk me through it: I type a question into Kepler Finance. What happens next, and how do I check the numbers I get back?**

Claude first interprets the question against the entire corpus of documents that Kepler has indexed, reconciling differences in terminology across companies and time periods. Kepler's retrieval layer then pulls figures from verified SEC filings, computes the result and assembles it into your desk's Excel template. To check a figure, you click once and trace it back to its exact line item, highlighted in the source document. Anthropic described this flow in its April 30, 2026 article on Kepler, the startup that makes the Kepler Finance research platform.